**If I put 500 as the amount in a Claude Managed Agents session budget, that's $500? And can I set it in euros?**

Neither. `max_list_cost.amount` is expressed in minor currency units, which means cents, so `"500"` is $5, `"2500"` is $25.00 and `"50"` is fifty cents. For $500 you would send:

```json
{"type": "limit", "max_list_cost": {"amount": "50000", "currency": "USD"}}
```

The amount must be an integer written as a string, greater than 0, with no leading zeros. A string is used instead of a number so that float rounding is never applied, and decimal forms such as `"25.00"` are rejected. As for euros, `max_list_cost.currency` takes an uppercase ISO-4217 code, but `USD` is the only supported currency.